`gateway.yaml.example` is the gateway config template in the Claude Gateway on Google Cloud example, stored in `examples/gateway/gcp` of the anthropics/claude-code repository. The template is described as "GCP-shaped": it uses Agent Platform (formerly Vertex AI) as the upstream and Google Workspace as the identity provider (IdP). It is part of a working example rather than a supported production deployment, so it is meant to be adapted to the user's environment.